**Playground, credential and model tools for Taktile Agents**

A product manager for customer onboarding wants to try out one of her team's agents, check that a stored credential works, and see which models are on offer. The team builds its agents in Taktile and has the Taktile connector, which brings the workspace into Claude.

The connector's tool list has entries for each need, all under the `agents__` prefix. Two tools concern the agent playground:

```
agents__invoke_agent_playground
agents__read_playground_session
```

Two concern credentials:

```
agents__list_credentials
agents__test_credential
```

One lists models:

```
agents__list_models
```

As the names indicate, the playground pair invokes the playground and reads a session, and the credential pair lists credentials and tests one. She should note the exact prefix on the last tool, because the Taktile connector also has a separate tool called `ai__list_models`.